**Q: My agent on Claude Opus 5.5 keeps losing its earlier reasoning partway through chats. Is there a tool that shows where my harness changes things it already sent?**

Yes: `prefix_diff.py`, the preserved-thinking migration script. Under preserved thinking (Claude Fable 5.1/5.2, Mythos 5.1/5.2, Opus 5.5+, Sonnet 5.5+, Haiku 5.5), a thinking block's signature records the system prompt, tools and messages before it, so editing those invalidates the block when you replay it to the Claude API. The script compares each captured request body with the next and finds such edits. Give it one conversation per `.jsonl` file, one body per line, in send order:

```text
python3 shared/preserved-thinking-migration/prefix_diff.py captures/conversation-0001.jsonl
```

Its output quotes changed conversation content, so it is not safe to share.